**Session events in Managed Agents on Amazon Bedrock**

In the beta Managed Agents API on Amazon Bedrock, a client works with a session's events through three endpoints. Each takes the session's identifier in its path.

```
GET  /anthropic/v1/sessions/{session_id}/events          List Events
POST /anthropic/v1/sessions/{session_id}/events          Send Events
GET  /anthropic/v1/sessions/{session_id}/events/stream   Stream Events
```

List Events and Send Events share a path and differ only in HTTP method. Stream Events adds `/stream` to the end of that path.

Several union types describe the events. A union type is one whose value can be any of several variants. The widest is `BetaManagedAgentsBedrockSessionEvent`, which covers all event types in a session. The `type` of a session event is described by `BetaManagedAgentsBedrockSessionEventType`, whose values include `user.message`, `user.interrupt` and `user.tool_confirmation`.

Two narrower unions cover what a client can send. `BetaManagedAgentsBedrockEventParams` holds the event parameters that can be sent to a session. `BetaManagedAgentsBedrockInputEvent` holds the events that can be sent, in the form in which the server returns them. Both unions have six variants, and user message, user interrupt and user tool confirmation are among them.

One detail affects every client that reads events. The result of a built-in tool call can be a `user.tool_result` event or an `agent.tool_result` event. This holds for List Events and for Stream Events alike, so code that reads from either endpoint should handle both types.